# Runbook: a nightly job in three stages

A nightly TypeScript job uploads a data export and labels customer reviews with Claude. It uses the Anthropic TypeScript SDK, with `client` as the SDK client and `mcpClient` as a connected Model Context Protocol (MCP) client.

## Stage 1: upload the export

The export is an MCP resource, read by its URI. The SDK's beta MCP helpers offer two destinations for a resource. `mcpResourceToContent(resource)` places it in a message's `content` array, and `mcpResourceToFile()` prepares it for upload. This stage uploads.

```typescript
import { mcpResourceToFile } from "@anthropic-ai/sdk/helpers/beta/mcp";

const fileResource = await mcpClient.readResource({ uri: "file:///path/to/data.json" });
await client.files.upload({ file: mcpResourceToFile(fileResource) });
```

## Stage 2: submit the reviews

A Message Batch groups many requests, and its methods sit under `client.messages.batches`. Every item in `requests` carries a `custom_id` identifier and a `params` object, which has exactly the form of a standard Messages API request.

```typescript
const batch = await client.messages.batches.create({
  requests: reviews.map((review) => ({
    custom_id: review.id,
    params: {
      model: "claude-opus-5-6",
      max_tokens: 1024,
      messages: [{ role: "user", content: `Label the sentiment: ${review.text}` }]
    }
  }))
});
```

Here `reviews` is the job's own array. Store `batch.id` for the next stage.

## Stage 3: collect the labels

Start this stage only after processing has finished, which the batch shows with `.processing_status === 'ended'`.

```typescript
const results = await client.messages.batches.results(batch.id);
for await (const entry of results) {
  if (entry.result.type === "succeeded") {
    console.log(entry.result.message.content);
  }
}
```

The status describes the whole batch, while `entry.result.type` describes one request. Read `entry.result.message.content` only from entries whose type is `"succeeded"`.